**Reacting when a Claude user toggles dark mode in an MCP App**

When the user switches to dark mode while a widget is open, the MCP App receives an update holding only the changed fields, not the full host context. The `App` class from `@modelcontextprotocol/ext-apps` delivers it as the `hostcontextchanged` event. Because an update can come early, the listener should be attached before `connect()` is called. The starting values are read separately, with `getHostContext()`, after `connect()` has resolved.